Wei is a backend developer adding Zoom calls that file a request to export or delete data, cancel a deletion and show past requests. He has been writing `:master` on his other Zoom permissions and assumes these follow suit.

They do not, according to the granular scopes reference in the partner-built Zoom plugin in Anthropic's knowledge-work-plugins repository. That file lists the OAuth permission string for each Zoom endpoint, and its Zoom Account Data Requests endpoints appear only with `:admin` scopes, with no `:master` variant:

```
data_request:write:request:admin    Create data (export/deletion) request
data_request:delete:request:admin   Cancel data deletion request
data_request:read:history:admin     List data request history
```

Wei uses these three strings as written. He also notes that creating a deletion request falls under the write scope, while the delete scope belongs to the endpoint that cancels one.